A web interface is where customers interact with a deployed Claude-powered support agent. It should be implemented as a user-friendly web UI. In the suggested approach to integrating Claude into a support workflow, building it follows the creation of the API wrapper, the simple layer that exposes the chatbot's code as an HTTP service. The two pieces together make up the approach to deploying a real-time support chatbot.